**Which tool logs Claude Platform on AWS traffic, and does it have blind spots?**

Use AWS CloudTrail. It can capture all requests that pass through the AWS gateway, so the route a request takes decides whether it is visible.

The blind spot is Claude Console traffic that reaches Anthropic directly. Console pages marked **No** under **Through AWS gateway** in the list of available pages are an example: their requests skip the gateway, and CloudTrail can't record them however the trail is configured.

"Can capture" also doesn't mean everything is on from the start. Operations classed as Management events are logged by default, but Data events, such as inference, need explicit data event logging, which brings additional CloudTrail charges.